The pin icon at the top of the Claude pane in Claude for Outlook, Anthropic's add-in for the Outlook inbox and calendar, keeps that pane open while you move from one email to another. Select it before you send a request, because pinning while Claude is already working can stop it. An unpinned pane can be closed or reloaded by Outlook as soon as you select a different email, and when that happens Claude stops.